**Beginner question: Claude asked to use my tool, and now I'm stuck. What are the pieces of handling that call?**

Handling a tool call from Claude has three parts. First, you parse the `tool_use` block, which is how Claude's call to a tool appears. Second, you format a `tool_result` response that carries your tool's outcome back. Third, you handle errors with `is_error`.

You can write this yourself as a manual loop, which is the right choice when you need human-in-the-loop approval, custom logging or conditional execution. Otherwise, the SDK tool runner (beta on every model) handles tool calls, tool results, error wrapping and conversation state automatically. It is available in the Python, TypeScript, C#, Go, Java, PHP and Ruby SDKs. The Rust SDK has no tool runner, so Rust code uses the manual loop.